Checking every outbound link on a city library's reading-list site takes an agent well over an hour of fetching pages and editing files. The developer currently starts it by hand from a terminal and wants it to happen at the start of each month without a reminder.

Two properties of Claude Managed Agents, Anthropic's beta agent harness on managed infrastructure, match this need. The first is long-running execution: it is meant for tasks that run for minutes or hours with multiple tool calls, which describes the link check. The second is scheduled execution, provided through scheduled deployments, which are recurring agent runs on a cron schedule.

The developer defines an agent for link checking, configures an environment for where it runs, and uses a scheduled deployment for the monthly repetition.